Kepler, the company behind the Claude-powered research platform Kepler Finance, had SOC 2 Type II certification as of April 30, 2026, the date of Anthropic's article on how Kepler builds with Claude. Its ISO 27001 certification was described at that date as underway, not complete. The article lists both alongside Kepler's audit logging, siloed customer environments and end-to-end provenance, as part of the compliance infrastructure that financial institutions require before they engage.